History teachers ask a quiz generator for ten questions on a single chapter. Since the upgrade to Claude Opus 4.6, the tool first reads neighboring chapters and chases side topics that no teacher requested. Its system prompt, written for an earlier model, still urges it to be as thorough as possible.

Claude Opus 4.6 does more exploration up front than previous models, especially at higher `effort` settings. This early work often improves the final result, so it isn't a defect. The trade-off is that the model might gather extensive context or pursue several research threads unprompted, and old encouragement toward thoroughness needs tuning.

The developer can replace blanket tool defaults with targeted guidance, such as "Use [tool] when it would enhance your understanding of the problem," and delete lines like "If in doubt, use [tool]." If Claude Opus 4.6 remains overly aggressive, a lower `effort` setting is the fallback.